Budget review is next week, and Tomasz, vice president of engineering at a payments startup, has to explain whether his developers' use of Claude Code is worth the expense. He wants figures tied to engineering work rather than a single monthly total.

Analytics for Claude Enterprise now include two Claude Code tabs: a value tab and a usage tab. The value tab estimates three things: productivity lift, cost per commit, and annual value. Working with his company's admin, Tomasz takes cost per commit to show what the tool costs per unit of committed work, and annual value to frame the return over a year. These figures are estimates, so he labels them that way on his slides. Both tabs arrived as part of Anthropic's new analytics and cost controls for Enterprise admins.